**Design note: prototyping a multi-tool science agent with Claude and ToolUniverse**

*Goal.* An ML engineering team wants repeatable scientific workflows that span several databases.

*Approach.* Use the ToolUniverse integration, a desktop extension in the Claude Desktop App. For data scientists, ML engineers, and platform and infrastructure engineers, it offers domain-specific tools without custom development, rapid prototyping of AI agents for science, and a way to integrate scientific data into ML workflows.

*Workflow request.* Claude with ToolUniverse can be asked to return a reusable workflow as a composed tool, one with clear inputs and outputs. The prompt below combines two such requests:

```
Build a reusable workflow that runs multiple literature searches in parallel, consolidates results, and produces a reproducible report. Return the workflow as a composed tool with clear inputs and outputs. Using ToolUniverse's UniProt, PRIDE, and KEGG pathway tools, design a complete proteomics workflow: from protein identification using mass spectrometry data to functional analysis and pathway mapping.
```

The proteomics portion integrates the UniProt and PRIDE databases, automates data processing and quality control of readouts, annotates protein functions, performs pathway analysis, completes statistical analyses with interactive visualizations and generates summary reports.

*Finding tools.* AIScientist.Tools, ToolUniverse's interactive web platform, is a live interface for discovering and executing tools, with 700+ scientific tools to explore. The ToolUniverse Documentation explains installation, usage and advanced features and has a quick start tutorial for a 5-minute setup.

*Support.* Peer questions go to the ToolUniverse Slack Community. Bug reports and feature requests go to GitHub Issues.

*Known risk.* ToolUniverse takes no responsibility for the accuracy, completeness or continued availability of third-party resources.